**Q: A teammate vanished from my Claude Code agent panel after it had been idle for a bit. Did it get killed? Do I need to respawn it?**

It has been hidden, not stopped, so no respawn is needed. In the agent panel, which lists teammates below the prompt input in in-process mode, idle rows hide 30 seconds after the whole panel goes idle. A hidden row reappears on that teammate's next turn, and you can bring it back by sending the teammate a message by name.

There is a second case to check. When more than three teammates are idle, the surplus rows collapse into a single `N idle agents` row, and pressing Enter expands it. Agent teams are experimental and require `CLAUDE_CODE_EXPERIMENTAL_AGENT_TEAMS=1`.